**By step 80 of my agent loop, the Messages API payloads are huge and the first token takes longer to arrive. Is there something built in for this?**

Message threads target that problem. The Messages API added them in beta on November 2, 2026, behind the `message-threads-2026-08-12` beta header. The API kept the conversation on the server, so each later request sent only the new messages. Long conversations and agent loops got smaller requests and a lower time to first token.

Watch the lifetime limits. A thread expired 5 minutes after its last request and was deleted no more than 1 hour after its last use. A loop that pauses longer than 5 minutes between requests, for example on a slow tool call, would find its thread expired.